Minimum required permissions is the rule for any GitHub credential passed to a Claude Managed Agents (beta) session. Work out which actions the agent performs, such as cloning a private repository, creating pull requests, or reading and creating issues, and grant only what those need. Tokens that reach broadly across your GitHub account should be avoided. The token type to create for this purpose is a fine-grained personal access token.